**I kicked off `/code-review ultra` eight minutes ago and it's still going. My usual `/code-review` is done way faster. Is it stuck?**

Eight minutes is within the normal range. In Claude Code, the local `/code-review` finishes in anywhere from seconds to a few minutes, while `/code-review ultra` takes roughly 5 to 15 minutes. The ultra command starts ultrareview, a research preview feature in which many reviewer agents work in a cloud sandbox and findings are independently verified.

It runs as a background task, so you can keep working in the session. Use `/tasks` to check on it. Stopping it there archives the cloud session and returns no partial findings.